Separation of concerns, in the Model Context Protocol (MCP) proposal SEP-2575 (created 2025-06-18, status Final), means breaking the initialization handshake into discrete RPCs. Its rationale is a protocol that is more modular, flexible and understandable, where every component has a single, well-defined responsibility. A client can then use only the parts of MCP that it needs. This follows the proposal's "pay as you go" principle, under which simple stateless features are the default and the overhead of stateful, long-lived connections appears only where it is required.